An overnight log-cleanup agent at a hosting company never finished. In the morning its developer finds the run stuck on a tool call that was waiting for someone's approval.

Nobody streams a scheduled session in Claude Managed Agents, Anthropic's hosted agent service. A call paused with `evaluated_permission: ask` therefore waits indefinitely unless code answers it.

She writes a webhook handler for `session.status_idled` and registers its URL in Console. The handler lists the session's events and answers every paused call with a `user.tool_confirmation` event. It denies each call unless she has supplied a rule that allows it.

One gap remains. With async tools (the deployment's `async_tools` setting), that webhook might not come. She adds a timer that lists the events of `running` sessions too, and makes sure each paused call is answered only once.